Model support for server-side fallback covers ten model IDs. This Claude Platform beta (header `server-side-fallback-2026-07-01`) retries a refused request on another model in the same API call, on the Claude API and on Claude Models on Google Cloud (Anthropic managed). The supported models, grouped by family, are:

- Fable: `claude-fable-5-2`, `claude-fable-5-1`, `claude-fable-5`
- Mythos: `claude-mythos-5-2`, `claude-mythos-5-1`
- Opus: `claude-opus-5-6`, `claude-opus-5-5`, `claude-opus-5`
- Sonnet: `claude-sonnet-5-6`, `claude-sonnet-5-5`